**Questions about cutting off access in Claude Enterprise**

These answers concern the Admin API for Claude Enterprise (claude.ai) organizations.

**Can I cancel access by deleting the person's invite?**
That works only while the invite is `pending`. `DELETE /v1/organizations/invites/{invite_id}`, or `client.organization.invites.delete(invite_id)` in the Python SDK, makes the emailed link stop working and requires `write:members`. Once the invite is `accepted`, the call returns 400 and the correct operation is removing the member. An `expired` invite gives a 400 too.

**I signed a member out everywhere through the API. What event should I expect?**
The sign-out endpoint, which is in beta and keeps the person a member, records each completed request as `org_user_trusted_devices_revoked`. The **Sign out everywhere** action produces an event of the same name. Owners find it in the audit log export that they download in claude.ai.

**Why is my sign-out request missing from the audit log?**
A request that stops partway is not written there. Organizations with the Compliance API can see it in the Activity Feed, where `completed` is `false`. The Activity Feed also shows completed sign-outs, along with how many trusted devices and sessions the request ended.

**Can I remove someone from a group instead?**
It depends on the group's `source_type`. Groups marked `direct` support every group endpoint. A `scim` group belongs to your identity provider, so a membership change through the API returns 400.